A product manager at a small software vendor is planning how customers will find her company's Claude add-on next year. An engineer suggests getting it added to the catalog file in Anthropic's plugin repository on GitHub, and she asks whether that file is a lasting home for outside vendors.

It is not. The file is `.claude-plugin/marketplace.json` in anthropics/claude-plugins-official, which holds the entries of the `claude-plugins-official` marketplace for Claude Code. The repository's README says that this file is being phased out for third-party plugins and will be reduced over time to Anthropic's own plugins. The README describes the repository as the home of Anthropic's own plugins and states that all plugins are now submitted at claude.ai/directory/manage, from which they are served across Claude products. Her plan should point to that page instead of the file.